When Claude isn't saving or recalling project notes in Claude Code Projects (public beta), check whether memory is switched off in claude.ai, because project memory depends on it. Recovery takes three steps in order: enable memory on the Capabilities page of your claude.ai settings, restart Claude, and begin a new thread. Team and Enterprise members who find they can't enable it need an Owner to allow memory first, either for the organization or for their role.